**The Authorization header for direct Claude API requests**

*No SDK, raw HTTP. Where does my credential go when I call Claude?*

Put it in the `Authorization` header, after the word `Bearer`:

```
Authorization: Bearer <token>
```

For the Claude API, `<token>` can be either of two credentials: an access token or a Developer API key. Direct HTTP requests that call Claude must send this header unless `x-api-key` is set. That other header is a legacy fallback, and it takes only a Developer API key. Alongside the credential, a direct request also needs the `anthropic-version` header and `content-type: application/json`. Anthropic's client SDKs send all of these for you if you later adopt one.